**Q: First time using Claude from PHP. What's the package called, and where can I read its code?**

The Anthropic PHP SDK is on Packagist as `anthropic-ai/sdk`, at https://packagist.org/packages/anthropic-ai/sdk. Its code lives in the GitHub repository `anthropics/anthropic-sdk-php`, at https://github.com/anthropics/anthropic-sdk-php. The two names differ, so use the Packagist name with Composer:

```bash
composer require "anthropic-ai/sdk" "guzzlehttp/guzzle:^7"
```

That command also installs Guzzle, the recommended HTTP client. The SDK automatically discovers any installed client that implements PSR-18, the standard that it uses for HTTP, and it configures Guzzle for streaming with no additional setup. You need PHP 8.1.0 or higher.